Hannah is writing the Kubernetes Deployment for her hospital software team's gateway. She wants the cluster to check whether each copy is alive, and separately whether it is ready for traffic, and she was about to script a fake sign-in to test both.

Claude apps gateway exposes two endpoints for monitoring each replica, which is one running copy of the gateway:

* `GET /healthz` is the liveness probe.
* `GET /readyz` is the readiness probe, and it verifies that the gateway's store is reachable.

Hannah points each probe at its endpoint and drops the script. One option changes the readiness answer: if a readiness grace period is set, `/readyz` keeps reporting ready for up to that long after the store stops answering. During that window, a ready result doesn't confirm that the store is responding.